**Every line on our P&L is off budget by something, and I can't write up all of them. What does the variance-analysis skill in Anthropic's finance plugin suggest for deciding where the cutoff goes?**

The skill uses materiality thresholds, which determine the variances that require investigation and narrative explanation. It names four factors for setting them. Financial statement materiality is typically 1-5% of a key benchmark such as revenue, total assets or net income. Line item size matters because larger items warrant lower percentage thresholds. More volatile items may need higher thresholds to avoid noise. The last factor, management attention, asks "What level of variance would change a decision?" The skill notes that it does not provide financial advice and that qualified financial professionals should review analyses before reporting.